# Troubleshooting a People brief drafted in Claude Cowork

A People brief is the one-page summary that Claude Cowork produces from open-text engagement survey responses. If a draft falls short, check the prompt and the working folder against the cases below.

**A theme ranks high because a few people wrote heatedly about it.** Confirm that the prompt asks Claude to "separate loud-minority comments from broad signal." That phrase directs Claude to count how many distinct respondents raised a theme and to weight by that, not by how forceful the writing was.

**Quotes carry names.** Put the privacy rule in the prompt in plain words: "Never attribute a quote to an individual." This is the instruction that tells Claude to omit names from quotes.

**The brief reports findings but gives leaders nothing to agree to.** Ask for "a draft 30-day action plan for each" theme. The readout then becomes something a leader can commit to in the meeting instead of filing away.

**Team and tenure breakdowns don't match the organization.** Look in the working folder, the folder on your machine that Claude reads from and writes the brief and action plan back to. It should contain the raw survey CSV, the org roster for segmentation, and last cycle's brief. The cuts come from your real structure when the export and roster are both there.

**The structure or voice isn't yours.** Drop an example you like into the working folder, and Claude matches its structure and voice.

**You don't know where to begin reviewing.** Add "flag anything you're not confident about" to the prompt, then start with the flagged items.